At a used-book marketplace, a spreadsheet tracks which automated jobs may call Claude, which identity each one runs as, and whose tokens are accepted. A developer wants code to create those entries and asks what can be scripted.

Claude Platform's Admin API creates and manages three kinds of Workload Identity Federation (WIF) resources: service accounts, federation issuers and federation rules. Their endpoints use the `/v1/organizations` path prefix, which the rest of the Admin API shares, and each request carries an OAuth bearer token with the `org:admin` scope.

In the Python SDK, the three groups are `client.organization.service_accounts`, `client.organization.federation.issuers` and `client.organization.federation.rules`:

```python
import anthropic

client = anthropic.Anthropic()
service_accounts = client.organization.service_accounts.list()
```

A rule that itself grants `org:admin` still has to be created in the Claude Console.